To estimate hosting costs for a family-history research agent, a developer subtracts each session's start time from its end time and multiplies by an hourly rate. That method counts time that Claude Managed Agents does not meter.

Session runtime on Claude Managed Agents costs $0.08 USD per session-hour, is measured to the millisecond, and accrues only while the session's status is `running`. Three statuses add nothing to runtime: `idle`, `rescheduling` and `terminated`.

Suppose a session exists for three hours but spends only 45 minutes in `running`. Its runtime charge is 0.75 × $0.08 = $0.06 USD, where the wall-clock method would give $0.24. The estimate should therefore sum time spent in `running`. Tokens are billed separately at the model's rates. On Amazon Bedrock, AWS bills Managed Agents usage and the $0.08 rate does not apply.